`rolling_truncation` (kind `blocks_removed`) is the preserved-thinking prefix break on the Claude API caused by a sliding window that drops the oldest turns whole, as in this Python slice:

```python
messages[-N:]
```

The retained turns' `thinking` blocks then follow a different history from the one their `signature` recorded. Without the `compact-2026-09-04` beta, no client-side form keeps the thinking. With the beta, on-demand compaction does keep it, provided the window summarizes the older turns rather than only dropping them.